Running the supplied file is optional for an Amazon S3 bucket registered through the Admin API as Enterprise Frontier Safeguards (beta) customer-owned storage. Resources created some other way are fine, provided that they match the file, so you still need a copy of it. The copy, with commands and your values filled in, comes from the Claude Console. An Organization Admin opens the Data retention page, selects **Organization** at the top, clicks **Finish setup** beside the bucket, and goes no further than **Create in AWS**.